**Reading a colleague's automation**

Diego inherited a repository in which a script runs on its own before some of Claude Code's tool calls but not others. He wants to learn when it triggers, why it skips certain cases, and which part to change.

That automation is a Claude Code hook, a user-defined handler that executes automatically at a fixed lifecycle point. Its configuration has three levels, and each one answers a different question:

* **Hook event**: the lifecycle point, here the moment before a tool runs.
* **Matcher**: the filter that decides which events fire the hook.
* **Hook handler**: the thing that runs, here the script.

To move the automation to another moment, such as session start, Diego changes the hook event. To widen or narrow which events fire it, he edits the matcher. To run something else, he replaces the hook handler.